`https://api.githubcopilot.com/mcp/` is the address of the GitHub MCP server. An agent in Claude Managed Agents declares it with an entry in `mcp_servers` that has three fields: `"type": "url"`, a `name` such as `"github"`, and the `url` itself. No credential appears in the entry; authentication comes from a vault attached when a session is created. In the Python SDK, the argument to `client.beta.agents.create` reads:

```python
mcp_servers=[{
    "type": "url",
    "name": "github",
    "url": "https://api.githubcopilot.com/mcp/",
}]
```